Channel trend, one of the views in the growth-pulse skill of Anthropic's small-business plugin, includes two default revenue comparisons. Against the prior period, revenue is green when flat or growing, yellow when down 0% to 10%, and red when down more than 10%. Against the same period last year, it is green when up 10% or more, yellow from down 5% to up 10%, and red when down more than 5%. The cutoffs are defaults that should be tuned to the owner's actual targets.